Hook validation at startup, as described in the plugin-dev hook-development skill, is the check Claude Code performs on hooks when it starts. Invalid JSON in hooks.json, the hook configuration file, causes a loading failure. Missing scripts cause warnings, and syntax errors are reported in debug mode. Once the session is running, the `/hooks` command shows the hooks loaded in the current session.